**When an Admin API key works for invites but not for service accounts**

A provisioning script authenticated with an `sk-ant-admin01-...` key can invite users, create workspaces, and audit API keys, yet it gets rejected once it tries to manage a service account, the non-human organization member used for CI jobs and backend services. The cause is the credential type. Those Admin API endpoints, reached through `client.beta.organization.service_accounts` in the Anthropic Python SDK (1.1.0 or later), take nothing but the `org:admin` OAuth credential, which an organization admin gets by running `ant auth login --profile admin --scope org:admin`.